**When I retrieve my Claude Message Batch by its ID, the outputs for each request come back right there in that response, correct?**

Not quite. In the Claude API, the Retrieve a Message Batch call is one step, and getting the results takes a second request. The response from the retrieve call includes a field named `results_url`, and a client makes a request to that URL to access the results of the Message Batch.

The order is therefore:

1. Call `GET /v1/messages/batches/{message_batch_id}` with the batch's ID.
2. Read the `results_url` field from the response.
3. Send a request to the value of `results_url`.